**A review habit: read findings by hand before automating the response**

Risk detection in self-hosted Claude Managed Agents runs checks on the agents you select. It offers ways to learn about results and, separately, a way to act on them automatically. One workable approach is to get familiar with the results first.

Start with notification. Email alerts depend on email being set up on the server first, so handle that early if you want them.

Next, learn the **Risk detection** page. During a check it shows **Check running**, and a check can last several minutes. Afterward, each row stands for one risk and one agent. An agent with two different risks therefore appears in two rows. The ordering puts high risk first, so reading from the top covers the most serious rows soonest.

To get the detail behind a row, select the risk and then pick a session. You will see the finding, the evidence for it, and a recommended fix. Ask of each one whether you would have wanted the agent halted.

That question matters because of what Auto-pause, the automatic pause option, does. When an agent is paused, all of its running sessions stop, new sessions are blocked, and the sandboxes of all its sessions end. Resuming the agent later does not recover those sandboxes. Consider an agent that is midway through a long build in its sandbox: a pause ends that sandbox, and resuming leaves it ended.

If your team accepts those effects, enable the option from the **Risk detection** page by clicking **More actions**, turning on **Auto-pause**, and confirming.